An analyst at a chain of community pools keeps postponing the comparison of one site against another, because the numbers sit in separate systems. She wonders whether other multi-site organizations have been stuck in the same place.

YMCA South Australia was, according to the Claude case study about it. Before adopting Claude, its challenge was scale. Each site generates its own membership, attendance, financial and program data. Comparing performance across sites meant working through multiple databases and thousands of records, and the manual effort meant the analysis wasn't happening as often or as deeply as the organization needed. The same limited capacity also had to produce a high volume of communications, operational documentation, tender submissions and stakeholder reports. With Claude, the organization later produced operational reports with cross-site benchmarking in less than 30 minutes.